To keep requests small, a container-image scanning assistant on Amazon Bedrock deletes old scan output from earlier messages as a chat grows. It has run this way on Claude Mythos 5.1, at an organization verified for Claude Mythos access, and an upgrade is next.

The trimming collides with the prefix check, which catches changes to `system`, `tools` or earlier messages when thinking blocks are sent back afterward. Claude Mythos 5.2 answers a request that fails this check with a 400 error. On Amazon Bedrock, that error is a breaking change from Claude Mythos 5.1, so a clean record on the old model proves nothing.

Because the code edits history between requests, the developer runs the prefix check test against `claude-mythos-5-2`, fixes every `prefix_binding_mismatch` entry, and makes the history append-only. Append-only history also keeps the prompt cache warm.